No custom tool has to be written for a lead agent to assign work in Claude Managed Agents (beta). Once an agent is a coordinator with a roster, its thread, the event stream holding its own conversation, comes equipped for two jobs: looking up who is on the team, and passing a task or message to a member. The lookup is `list_agents`. The task or message, including a follow-up to a subagent called earlier that retains its prior turns, goes through `send_to_agent`.